**Q: Right now a crontab on my laptop kicks off a Claude Managed Agents session every Friday. Surely I don't need my own scheduler for this?**

You don't. Scheduled deployments run an agent on a recurring cron schedule. The feature is made up of deployments and deployment runs, which the SDK exposes as `client.beta.deployments.*` and `client.beta.deployment_runs.*`.

Two controls come with it. Deployments support pausing, including auto-pause, and they have deployment budgets for capping spend.

As with the rest of Managed Agents, this is beta functionality. The SDK sets the `managed-agents-2026-04-01` header on deployment and deployment run calls for you.